`flutter_zoom_videosdk` is the Flutter package for the Zoom Video SDK. The Flutter setup guide in the Zoom plugin, a partner-built Claude plugin in Anthropic's knowledge-work-plugins repository, installs it in two steps. First the package is declared under `dependencies`, where `<version>` is a placeholder for the version number, and then the dependencies are fetched.

```yaml
dependencies:
  flutter_zoom_videosdk: ^<version>
```

```bash
flutter pub get
```